**Is WAG something Anthropic invented on its own, or is there a spec behind it? And whose name ends up on the calls, mine?**

There is a published draft. Workload authorization grants (WAG) are based on the Workload Authorization Grant draft specification, listed on the IETF datatracker as `draft-carleton-workload-authz-grant` (https://datatracker.ietf.org/doc/draft-carleton-workload-authz-grant/).

The calls aren't made as you. WAG is part of agent identity in Claude Managed Agents, and it lets an agent access an MCP server under the agent's own identity. For you as the developer, the practical result is that no token or secret exists for you to create, keep in storage, or rotate for that MCP access. The feature is in beta on the Claude API, and your organization has to request access before using it.